**Wait, do agents in Claude Managed Agents lose access to my MCP server after 45 seconds? That seems far too short to do anything useful.**

The 45 seconds apply to a different token. Two credentials are involved when you accept workload authorization grants (beta, available by request). The grant is the JWT that Anthropic sends to your token endpoint, and it expires at most 45 seconds after it's issued. The access token is what your authorization server returns in exchange, and your server reports its lifetime in `expires_in`. A sample response uses 300:

```json
{
  "access_token": "eyJhbGciOiJSUzI1NiIs...",
  "token_type": "Bearer",
  "expires_in": 300,
  "scope": "tickets:read"
}
```

The access token is what your MCP server validates. To renew it, Anthropic signs a new grant.